**Glossary: terms that appear in Enterprise Admin API scope descriptions**

Each entry explains a term and names the scope (a permission on an Enterprise Admin API key) connected to it.

**Claude Tag.** Claude working as a teammate in Slack. In the Claude Tag API, `read:claude_tag` reads Claude Tag's Slack settings and its Bundles.

**Bundle (Claude Tag Bundle).** A set of access with a name, holding things such as connectors and repositories, that Claude can use in a Slack channel or workspace.

**Code artifact.** A kind of artifact that includes Claude Docs documents. It matters during deletion: when `delete:compliance_user_data` deletes a chat, the chat's other artifacts are deleted with it and its code artifacts remain. The scope can delete code artifacts themselves, along with files, projects, and project documents. It works only while the Compliance API is on.

**Claude Code managed settings.** Settings applied either organization-wide or by group. The beta Claude Code Managed Settings API exposes that choice, the group order, each group's settings, and the default settings for everyone else. `read:claude_code_managed_settings` reads them and `write:claude_code_managed_settings` changes them, in both cases only for the organization the key was created in.

**Project tag.** A tag set on a project, where each tag has a list of values. In the beta Admin API for project tags, `read:project_tags` reads the organization's tags, their value lists, and the tags on each project. `write:project_tags` adds values and sets or removes a project's tags. Private projects are within reach of both scopes.

**Claude Academy enrollment.** A record read through the Admin API with `read:academy`. The data available to that scope includes members' email addresses.